Your Anthropic account team handles requests for access to self-hosted Claude Managed Agents, the form of Claude Managed Agents in which you run the server. Members of a Claude Console organization that already has access take a different path: they sign in to the Claude Console at https://platform.claude.com and switch to that organization.